**Will an oversized batch `max_tokens` just get capped on Claude Sonnet 5.6?**

*Our nightly batch sends the `output-300k-2026-03-24` header with a high limit. I heard the header does nothing on the new model, so I expect shorter outputs at worst.*

You'd get errors, not shorter outputs. On Claude Sonnet 5.5, the `output-300k-2026-03-24` beta header raises the output limit for batch requests. Claude Sonnet 5.6 doesn't offer extended batch output, and the header has no effect on it. A request whose `max_tokens` exceeds the standard limit therefore returns an error. Lower the value so that it fits within the standard limit before pointing the nightly job at Claude Sonnet 5.6. The parameter is `maxTokens` in Java and PHP and `MaxTokens` in C# and Go.